Kwame's archive app lets historians question stacks of scanned ledgers, and he wants numbers before he changes how conversations are sent. He already caches the prompt.

Message threads, a Claude API beta (`message-threads-2026-08-12`) that stores the conversation on the server, were measured on a similar load in the Claude Cookbook's latency optimization test, published November 2, 2026. It ran Haiku 5.5 at low effort with thinking disabled and caching on, and reported time to first token (TTFT) for calls after the first.

With 16 scanned pages (87,297 prompt tokens), the thread halved TTFT from 1.27s to 0.63s by shrinking each request from 22.3 MB to 0.3 KB. At 8 pages TTFT went from 0.82s to 0.48s, and at 4 pages from 0.61s to 0.40s, so savings grew with page count. Latency changes with service conditions, so Kwame's own runs may not replicate these figures.